Users of a home-renovation estimator on Claude Fable 5 stare at a spinner during long calculations. The developer fakes progress text on a timer, keeps separate conversations for easy and hard questions, and has no neat way to give an instruction that should last a single turn.

Claude Fable 5.1 (`claude-fable-5-1`) introduced features for each of these. `thinking.display: "updates"` supplies progress updates. Per-message `effort` lets the effort level be set message by message. Turn-scoped `clear_at` system messages cover the short-lived instruction. The release also added content provenance. It has no Priority Tier.

Claude Fable 5.1 is the previous Fable, still served and selectable by id. Since this is effectively a rebuild, `claude-fable-5-2` is preferred; it has the same API surface as Claude Fable 5.1, plus four breaking changes of its own.